The business-pulse skill belongs to Anthropic's small-business plugin, published in the GitHub repository anthropics/knowledge-work-plugins. It produces a one-page, cross-functional snapshot of a business for owners of small and medium businesses. To build that page, the skill has Claude pull live data from every tool the owner has connected, synthesize the results into a single brief that can be scanned quickly, and surface the one most important thing the owner should act on today.